**Q: I've heard of "efficiency-first" and "capability-first" for choosing a Claude model. Are those two names for one process?**

They are two processes that run in opposite directions.

Efficiency-first moves up. You implement on Claude Haiku 5.5, a faster and more cost-effective model, test your use case thoroughly, and evaluate whether performance meets your requirements. You upgrade only if necessary for specific capability gaps.

Capability-first moves down. You implement on Claude Opus 5.6, optimize your prompts, and evaluate whether performance meets your requirements. As you refine the workflow, you try a more efficient model or a lower level of the effort parameter, which trades intelligence for speed and cost. Capability-first has one upward exit: if evals at `xhigh` or `max` effort still fall short on demanding reasoning or long-horizon agentic work, move to Claude Fable 5.2.